While building a tour operator's trip-planning assistant in Claude Code, a developer keeps pasting in her own notes on caching prompts and rendering itinerary cards whenever the conversation turns to those topics. She has installed the Claude Code plugin from Claude for commerce, the open-source blueprint for shopping and merchant agents, but has used only its four commands.

The plugin also carries six skills, one for each of these subjects:

- the architecture
- prompt caching
- UI as tools
- trust and safety
- evals
- merchant operations

These skills load whenever a Claude Code conversation matches them. When she asks how to show an itinerary as a UI component, that matches UI as tools, and a question about caching matches prompt caching. The six skills support development in Claude Code. They are separate from the five skills that each of the two commerce agents has.